Shells and CI jobs collect stray credentials, and the Anthropic Terraform provider normally chooses among them by its credential lookup order. If you want that choice taken out of the environment's hands, name the Claude API profile in the configuration itself. A provider block that does so disregards all other credentials in the environment and always authenticates with the named profile. The argument for this is `profile`, written in the block as, for example, `profile = "admin"`.